**Session archived. Is the workflow gone?**

*Claude Managed Agents: I archived the session before asking the agent for its dynamic workflow. Any way to get it? And what else blocks this?*

An archived session is one of the cases where the workflow can't be obtained. In Managed Agents (beta), the only way to read it is to have the agent print it, and that fails when:

- no run has happened yet
- a run is still open
- the session is archived
- the agent no longer has the workflow
- the printed phase names don't match the run's `workflow_run.created`

What remains is the run's events and threads. You can still change the agent or your code on that basis, but state that the conclusion is an inference from events and threads, not from the workflow.